**Q: Standard/Premium seats vs. the current Claude Enterprise plan: what's the difference in limits and billing?**

The main difference is the usage cap on each seat. Older seat-based Claude Enterprise plans, the ones with Standard and Premium seats, apply per-seat usage limits. The current usage-based Enterprise plan has none. Its seat fee pays only for access to the platform and includes no token allowance, so all usage across Claude, Claude Code, and Cowork is billed separately at standard API rates according to what the team actually consumes. To manage costs on the usage-based plan, admins can set spend limits for the organization and for individual users. Organizations that still have Standard and Premium seats can't stay on that billing model past their next contract renewal.